**Glossary of Claude Code for Enterprise terms**

These terms come up when an organization adopts Claude Code, Anthropic's coding agent.

**@Claude in Slack.** Tagging @Claude in a thread that holds a bug report or a feature request hands the work off. Claude reads the whole thread, works through the task in stages and posts the pull request in that thread. The channel history keeps everything visible to the team.

**Claude Security.** This beta product finds issues in code that an organization already has and suggests fixes. The Enterprise plan includes it for managed vulnerability scanning.

**Code Review.** Pull requests can be checked automatically with this feature, in whichever repositories a team chooses.

**Deployment options.** Claude Code deploys through Anthropic Cloud (SaaS), Amazon Bedrock, Gemini Enterprise Agent Platform or Microsoft Foundry. The last three integrate with existing IAM (identity and access management) configurations, plus CloudTrail logging on AWS. A cloud provider may also offer VPC isolation and private endpoints.

**Enterprise plan.** The Claude Enterprise plan has all Team plan features and more. Besides Claude Security, it adds group spend limits, role-based permissions, SCIM (account provisioning), audit logs, the Compliance API, custom data retention controls, network-level access control and IP allowlisting.

**Managed rules.** Rules that admins set are called managed rules, and they take precedence over the rules developers add.

**Security guidance plugin.** An optional plugin, it reviews the code that Claude writes as the work proceeds.

**Server managed settings.** From one admin panel, admins set tool permissions, file access and MCP (Model Context Protocol) servers for their whole organization. MDM (mobile device management) is not required.